The effort level named `xhigh` arrived on Claude Opus 4.7 with the April 16, 2026 release. In the ordering of effort levels it falls between two others:

```
high < xhigh < max
```

Anthropic tuned it for long-running agentic and coding tasks, meaning work that lasts over 30 minutes and has a token budget in the millions. Using it on Opus 4.7 requires no beta header.